**A curl command to check a Claude Managed Agents vault**

*Before I write any real code, I'd like to poke at my vault from the terminal. I have an Anthropic API key and the vault's ID. What do I type?*

Set `VAULT_ID` to the vault's unique identifier and `ANTHROPIC_API_KEY` to your key, then call the beta Retrieve a Vault endpoint of the Claude API:

```bash
curl https://api.anthropic.com/v1/vaults/$VAULT_ID \
    -H 'anthropic-version: 2026-10-21' \
    -H 'anthropic-beta: managed-agents-2026-04-01' \
    -H "Authorization: Bearer $ANTHROPIC_API_KEY"
```

Here the key is passed as a bearer token in the `Authorization` header. A successful call answers with status 200 and a `BetaManagedAgentsVault` object, which describes a vault that stores credentials for agents to use in sessions. This command targets `api.anthropic.com`; Claude Platform on AWS and Google Cloud use other URLs and authentication.